"I'll call it test for now and rename it later," says the Primary Owner at a commercial real-estate brokerage. An engineer has asked her to start the claude.ai side of connecting a lease-search MCP server.

She is creating an MCP tunnel in Claude Enterprise, and its name can't be changed later, so the real name should go in at the start. Once the organization has access to MCP tunnels, an Owner or Primary Owner goes to **Organization settings > Tunnels** in claude.ai, clicks **Create tunnel**, and enters the name.

She then copies two values for the engineer: the **Tunnel ID**, which starts with `tnl_`, and the **Domain**, which looks like `abc123.tunnel.anthropic.com`. They go into the Helm `values.yaml`:

```yaml
tunnel:
  id: tnl_01...
  domain: abc123.tunnel.anthropic.com
```